Sutro is a made-up robotaxi company in San Francisco that supplies the shared story for all six Building blocks programs in Anthropic's `anthropics/cwc-workshops` repository. In the story, fourteen of its cars stop in-lane at Fell & Masonic on a Saturday night, just before a festival lets out. The code can be used without knowing the story, and users can swap in their own data while the shape of each program holds.